**What Claude Code depends on for search**

When searching stops working in Claude Code, the relevant dependency is ripgrep. Claude Code relies on this tool for search and, in most cases, comes with it already, although inclusion is the usual case and not a guarantee. Someone preparing a machine for Claude Code therefore normally doesn't need to fetch ripgrep beforehand, and can consult the search troubleshooting guidance if a search failure appears after installation.